# Four assumptions that `ant apply` doesn't honor

People who arrive from other infrastructure tools bring expectations to `ant apply`, the command in Anthropic's `ant` CLI that syncs Claude Managed Agents resources from files. These four are wrong.

**"Deleting a line resets the setting."** This fails for a key nested inside a field, such as a toolset's `default_config` or the `permission_policy` within it. After the deletion, `ant apply` can report no change and leave the old value in place. Some other update to the same resource can then reset the key to its default, and the plan won't show it. Writing `{}` isn't the answer either. State the complete value you want, even when it equals the default:

```yaml
tools:
  - type: agent_toolset_20260401
    default_config: {permission_policy: {type: auto}}
```

`metadata` is the exception: a key deleted there is removed.

**"A matching file takes over the existing resource."** An agent made in the Console, with `ant beta:agents create` or through an SDK can't be adopted. Describing it in a file yields two agents.

**"A refusal proves that somebody edited the deployment."** On some `ant` versions before 2.18.0, the refusal comes from the CLI itself, which misreads the `async_tools` field in the deployment's response as an edit. Updating to 2.18.0 or later removes that false alarm.

**"Everything can be declared in a file."** Agents, environments, skills, memory stores, vaults and deployments can. Sessions, uploaded files and credentials can't, because `ant apply` doesn't manage them.